"AI Fluency for pK-12 Train the Trainer", a Claude Academy course, groups its lessons into two parts. The first part, "Welcome", contains a single lesson, "Introduction: From learner to trainer". The second part, "pK-12 Train the Trainer Kit", contains the remaining three: "How to use the kit", "Deck and facilitator guide" and "Learner workbook".